Customers of an event-venue booking service pay a flat fee to have a contract summarized with Claude Haiku 5.5. Margins look healthy until someone uploads a stadium agreement hundreds of pages long, and the developer wants to spot such uploads beforehand.

Haiku 5.5 has two sets of rates on the Claude API, split by prompt length:

- At or under 100,000 tokens: $0.10 USD per million input tokens and $0.50 USD per million output tokens.
- Over 100,000 tokens (the long-prompt prices): $0.50 USD per million input tokens and $2.50 USD per million output tokens.

Crossing the line multiplies both the input and the output rate by five. To learn which set a contract falls under, use token counting with the `claude-haiku-5-5` model before summarizing. The service can then quote a different fee for contracts in the higher tier.